**What's the "resume" event after `budget_reached` in Managed Agents?**

*I've been hunting for something to send once finance approves more spend on the session.*

There isn't one. When a Claude Managed Agents session (beta) goes idle with a `stop_reason.type` of `budget_reached`, its tracked list cost has reached the session's budget, and no event you send will resume it. That includes `user.message`.

The fix is on the budget itself, and you have two options. Change the budget to a value above the list cost that the session has already consumed, or remove the budget. After either change, the work that the budget paused resumes automatically, with nothing further to send. If you raise the budget, compare the new value with the consumed cost first, since it has to exceed that cost.